**Seeing which workspaces are on a telemetry destination's list**

To find out which workspaces appear on a telemetry destination's workspace list, a Claude API caller sends a `GET` request to that destination's `workspaces` path, putting the destination in place of `{destination_id}`:

```
GET /v1/organizations/telemetry_destinations/{destination_id}/workspaces
```

The workspaces come back with the newest entry at the start of the listing. Among the beta organization endpoints, this operation goes by the name List Telemetry Destination Workspaces.